An IT generalist at an architecture studio keeps a simple inventory of what each add-on brings to the team's AI assistant. A project lead has asked to connect the studio's drawings and folders in Zoho WorkDrive, so he needs the exact names of the tools involved.

The Claude marketplace listing for the Zoho WorkDrive MCP connector names four tools:

```
ZohoMCP_executeTool
ZohoMCP_getFeatures
ZohoMCP_getSchema
ZohoMCP_listTools
```

All four names begin with the prefix `ZohoMCP_`, and the remaining parts are `executeTool`, `getFeatures`, `getSchema` and `listTools`. He copies them into the inventory exactly as written.

Beside the names he records what the listing says the connector does. It enables AI assistants to manage files and folders using natural language, and it can search, access, organize, upload, and manage them across WorkDrive. With the required permissions, it can also create, update, move, and share them.